Hours after deploying a Claude API cost change, a Console organization can already compare tokens by reading hourly buckets from `usage_report/messages` for the periods before and after. Dollars for the current day are absent from every legacy report. To get them, wait until the `data_refreshed_at` value covers both periods being compared, and then read them from `/analytics/cost`.